A lending operations manager wants faster loan decisions without dropping any category of risk. Anthropic's "Building Effective AI Agents" guide sketches a hypothetical multi-agent parallel workflow for financial risk assessment of loan applications and investment proposals. After a request is submitted, a data aggregation agent collects information such as credit reports, financial statements, market data and regulatory filings. Four agents then analyze it simultaneously, each with its own tools: a credit risk agent, a market risk agent, an operational risk agent and a regulatory compliance agent. A risk aggregation and decision engine consolidates their assessments, weights them according to institutional policies, and synthesizes risk profiles. Decision makers receive approval/denial recommendations, risk scores and detailed analysis reports. The speed comes from the four analyses running at the same time.